`atac_peakvi.md` is a reference file in the scvi-tools skill of the Bio-Research plugin, which Anthropic publishes in its knowledge-work-plugins GitHub repository. Its path is `bio-research/skills/scvi-tools/references/atac_peakvi.md`. The file covers analysis of single-cell ATAC-seq (scATAC-seq) data with PeakVI, a deep generative model for that data type, and it names three uses: dimensionality reduction, batch correction and differential accessibility. It is organized as numbered steps with Python code, beginning with loading and preparing the ATAC data.